Noor expected the bug check on her branch to discuss a commit from Monday, and it didn't. She wants to know what gets included when she names nothing.

With no target, `/code-review` in Claude Code reviews her branch's commits ahead of the `origin` remote's default branch, plus uncommitted changes to tracked files. Three cases change which commits it covers. On a detected Graphite or git-town stack, v2.1.347 or later compares against the parent branch. Otherwise, Claude Opus 5 at `medium` or `high` effort compares against the branch's upstream and skips commits already pushed there. On any other model or effort level, v2.1.359 or later can compare a fork against a remote named `upstream`.

To review the whole branch, Noor passes a target:

```text
/code-review main...my-feature
```